Another team handed Lena a plain JSON schema for the data that her small script must produce, and she has no wish to add a validation library just to use it. For now she tells Claude "reply in JSON" and runs `JSON.parse` on the text.

The Anthropic TypeScript SDK accepts a raw JSON schema through `jsonSchemaOutputFormat`, imported from `@anthropic-ai/sdk/helpers/json-schema`. Lena declares the schema `as const`, passes the helper's result as `output_config.format` to `client.messages.parse()`, and reads the parsed object from `message.parsed_output`.

```ts
import { jsonSchemaOutputFormat } from '@anthropic-ai/sdk/helpers/json-schema';
import Anthropic from '@anthropic-ai/sdk';

const client = new Anthropic();

const NumbersResponse = {
  type: 'object',
  properties: {
    primes: { type: 'array', items: { type: 'number' } },
  },
  required: ['primes'],
} as const;

const message = await client.messages.parse({
  model: 'claude-sonnet-5-6',
  max_tokens: 1024,
  messages: [{ role: 'user', content: 'What are the first 3 prime numbers?' }],
  output_config: {
    format: jsonSchemaOutputFormat(NumbersResponse),
  },
});

console.log(message.parsed_output?.primes); // [2, 3, 5]
```